**Q: The Claude Code display flickers for me. Can I switch to a smoother view without losing the chat I'm in the middle of?**

Run this in your current session:

```
/tui fullscreen
```

Claude Code 2.1.110 (April 15, 2026) added the `/tui` command and a matching `tui` setting. The `fullscreen` option switches to flicker-free rendering in the same conversation, so you keep your place.

If you find that fullscreen mode scrolls the conversation when you don't want it to, the same release added a config named `autoScrollEnabled`. It lets you disable conversation auto-scroll in fullscreen mode.